Telescope makers post their manuals online, and an astronomy club's help bot currently downloads each one, encodes it, and sends it along, all to get answers that name a page. The bot already stores every manual's web address.

Those steps can go. For the Claude API's citations feature, a PDF `document` block can point at an address through a `source` of type `url`, with no embedded data and no upload. Using the Python SDK with `claude-opus-5-6`, where `pdf_url` holds the manual's address:

```python
import anthropic

client = anthropic.Anthropic()
response = client.messages.create(
    model="claude-opus-5-6",
    max_tokens=1024,
    messages=[{"role": "user", "content": [
        {
            "type": "document",
            "source": {"type": "url", "url": pdf_url},
            "citations": {"enabled": True},
        },
        {"type": "text", "text": "How do I align the finder scope?"},
    ]}],
)
```

The API extracts the text and chunks it into sentences. Scanned manuals without extractable text remain uncitable.